**Routines in Claude Tag belong to a channel**

A routine in Claude Tag (Claude in Slack) is standing work, and it is attached to a channel. You set it up in the channel where its output should post. When it runs, it uses that channel's connections, meaning the tools an admin linked for the channel, such as GitHub or Drive. The choice of channel therefore settles both where the routine posts and what it can reach.